A single slow tool call from Claude gets answered twice when async tools are used on the Messages API: first with a notice that the work is running, then with the outcome. Both `tool_result` blocks identify the call by one shared ID. In Anthropic's Python example, the futures in `running` and the package names in `packages` are stored under that ID, so a finished future leads back to its call. The field that carries it is `tool_use_id`.

```python
for tool_use_id, future in list(running.items()):
    if not future.done():
        continue
    del running[tool_use_id]
    package = packages.pop(tool_use_id)
```